**Troubleshooting: the recorded split and the result rows use different IDs**

*Setting.* A Claude-powered app is about to be hill-climbed, meaning improved in rounds against a fixed eval. Its cases were divided into train (transcripts read each round to propose changes) and test (scored but never read). The split is stored in `_state.json`, and the run of the unmodified app wrote `baseline/results.jsonl`.

*Symptom.* IDs listed for train or test have no matching row in the results.

*Cause to check.* A runner that sanitizes ids for use in file paths keys its rows on the sanitized form. In an illustrative case, the dataset calls a case `refunds/late fee` and the runner writes `refunds_late_fee`. A split copied from the dataset then names a case that the results know under another string.

*Fix.* Take the IDs from the `prompt_id` field of `baseline/results.jsonl` and record them in `_state.json` character for character.

*A trap in that file.* The baseline scores are now at hand, and they must play no part in deciding which cases join train. Membership comes from a random draw, stratified by each case's first tag, `tags[0]`. If train holds too few failures to reveal a pattern (a handful to a couple dozen are needed), draw a larger train set and do not hand-pick the worst cases.

*Confirming the repair.* With the IDs matching, compute the baseline mean of each slice. The two should agree within noise. When they disagree, re-draw before round 1 begins. After that the split is fixed for the rest of the hill-climb.